`CMA_CONSOLE__URL` is the environment variable for `console.url`, which holds the address where people open the console on a self-hosted Claude Managed Agents server. Email alerts from risk detection link to this address. The setting has no default, and without it the alerts have no link. Docker Compose and Kubernetes deployments set it in the settings file:

```yaml
console:
  url: https://cma.example.com
```

If the file already has a `console` section, add `url` to it, because the server doesn't start with two `console` sections.